**Halfway through listing Claude Managed Agents sessions I raised `limit` and it worked. Then I edited the creation-date filter and got a 400. Why one and not the other?**

The two are treated differently by `GET /v1/sessions` in Claude Managed Agents (beta). Page size is free to vary, so `limit` can take a new value on any paginated request. A `created_at` filter is restricted: if you change it so that the cursor's position falls outside the filter, the API answers with a 400 error. The cursor here is the value you pass in `page`. Sending that cursor with a different `order` also returns a 400. The remaining filters can change from request to request. After a `created_at` change that excludes your position, drop the cursor and start from the first page.